**Sharing a team's Claude Code extras without zip files**

Samir leads a mobile team. Whenever someone joins, he sends an archive of custom commands, agents and hooks along with notes on where each piece goes.

The plugin system replaces that routine. Released in Claude Code 2.0.12 (October 9, 2025), it extends Claude Code with custom commands, agents, hooks and MCP servers from marketplaces, the places plugins are installed from. It came with these commands:

- `/plugin install`, `/plugin enable/disable` and `/plugin marketplace` for managing plugins
- `/plugin validate` for checking a plugin's structure and configuration

Samir can package his extras as a plugin and run `/plugin validate` before sharing it. For the team, the release added `extraKnownMarketplaces`, which provides repository-level plugin configuration, so the setup travels with the project his developers already work in.